**Five new IAM roles for retained data appeared after our EFS setup. What does a caller have to prove to assume one?**

Those are the ingest, read, maintenance, media-erasure and verify roles that the Terraform file creates for an Enterprise Frontier Safeguards (EFS) customer-held S3 bucket on Claude Platform. Each is named `anthropic-efs-<role_digest>-<role>`, where `role_digest` is 20 characters specific to the bucket.

The trust policy allows `sts:AssumeRole` only when all of these hold:

- The caller is an `anthropic-storage-broker-*` role in Anthropic's AWS account.
- `aws:PrincipalOrgID` matches Anthropic's AWS organization.
- `sts:ExternalId` matches the value built from `organization_id` and any `user_profile_id`.
- `sts:SourceIdentity` is one the role allows, such as `anthropic-efs-ingest` for ingest or `anthropic-efs-purge` for media-erasure.